**What happens in the Anthropic Java SDK when a required request field is never set? And if leaving it out is intentional, how do I say so?**

Normally the builder's `build()` method throws an `IllegalStateException` when a required body parameter or property is unset. To omit one on purpose, call its builder method with `JsonMissing.of()`, from the class `com.anthropic.core.JsonMissing`:

```java
import com.anthropic.core.JsonMissing;
import com.anthropic.models.messages.MessageCreateParams;
import com.anthropic.models.messages.Model;

MessageCreateParams params = MessageCreateParams.builder()
    .model(Model.CLAUDE_OPUS_5_6)
    .maxTokens(1024L)
    .messages(JsonMissing.of()) // create() gets an error from the API
    .build();
```

Only some required parameters can be omitted like this. On a Messages request, `create()` and `createStreaming()` throw an exception without `model` or `maxTokens`, and `createStreaming()` also throws one without `messages`.